**Changing `allowedEgressHosts` in a running app**

In Claude Desktop 20.3155.0 or later on third-party (3P), a changed `allowedEgressHosts` egress allowlist takes effect without a restart, after the app's next configuration check. Open chats, tasks, and Code sessions use the new list from the next message. Code sessions over SSH, in WSL, or with background work are an exception: they keep the old list until they start again, which is why the app still asks the user to restart when a host is removed. A list from the Enterprise Admin Console or a bootstrap server also waits if another changed setting needs a restart.